**Frequently asked: files in Claude Managed Agents sessions with the Anthropic Go SDK**

These answers apply to the beta methods under `client.Beta`.

**Can a local file be passed straight to `Sessions.New`?**
A session's file resource refers to a file by ID, so the upload comes first. `client.Beta.Files.Upload` returns an object with an `ID`, and that `file.ID` then goes into the `Resources` field of `anthropic.BetaSessionNewParams`.

**What does the upload call accept?**
An open file handle works as the `File` field. Both the open and the upload return an error to check:

```go
f, err := os.Open("inventory.csv")
if err != nil {
    panic(err)
}
defer f.Close()

file, err := client.Beta.Files.Upload(ctx, anthropic.BetaFileUploadParams{File: f})
if err != nil {
    panic(err)
}
```

**How is the mount location chosen?**
`Resources` is a slice of `anthropic.BetaSessionNewParamsResourceUnion`. A file is described by the `OfFile` variant, in which `FileID` says which upload to use and `MountPath` says where it is mounted:

```go
Resources: []anthropic.BetaSessionNewParamsResourceUnion{{
    OfFile: &anthropic.BetaManagedAgentsFileResourceParams{
        FileID:    file.ID,
        MountPath: anthropic.String("/inventory.csv"),
    },
}},
```

**Does the file need a request of its own after the session is created?**
Not when it is known in advance. One `client.Beta.Sessions.New` call can carry `Resources` together with `Agent: anthropic.BetaSessionNewParamsAgentUnion{OfString: anthropic.String(agent.ID)}` and `EnvironmentID: environment.ID`. The agent must already exist; it is created once and referenced by its stored ID.

**Can async tools be enabled in that same call?**
Yes. The `AsyncTools` field takes an `anthropic.BetaManagedAgentsSessionAsyncToolsParamsUnion`, and setting `OfEnabled: &anthropic.BetaManagedAgentsSessionAsyncToolsEnabledParams{}` on it turns them on.